An engineer building a cost dashboard for a log-analysis agent on Claude Opus 5.5 counts all reasoning as output. Her totals never match the bill on multi-step jobs.

The Claude API treats thinking, the reasoning Claude does before answering, according to when it was produced:

| Thinking from | Counts toward `max_tokens` | Uses the context window | Billed as |
| --- | --- | --- | --- |
| The current request | Yes | Yes | Output |
| Earlier requests of the turn in progress | No | Yes | Input |
| Earlier turns, on a model that keeps them | No | Yes | Input |

Claude Opus 5.5 keeps thinking from earlier turns, so all three rows apply. Her dashboard should record fresh thinking as output and returned thinking as input. When sizing `max_tokens`, she allows only for the current request's thinking, but her context window estimate has to include all three kinds.